Subtotal is a service that connects brands to verified purchase history. The history comes from consumers' retailer accounts, and consumers choose whether to share it. Amazon, Walmart and Target are named as examples of those retailers in the Claude marketplace listing for Subtotal: For Brands, the plugin that brings Subtotal's data into Claude for a brand's teams to ask about.